**Update Bundle Domain: curl example**

Update Bundle Domain, a beta Claude Tag endpoint of the Claude API, changes a Bundle's network rule. This curl call sets the rule's hosts to `example.com` and `*.example.com`. It sends the `anthropic-version: 2026-10-21` header, the beta header `experimental-claude-tag-2026-10-21`, and the API key as a bearer token.

```bash
curl https://api.anthropic.com/v1/organizations/claude_tag/bundles/$BUNDLE_ID/domains/$DOMAIN_ID \
    -H 'Content-Type: application/json' \
    -H 'anthropic-version: 2026-10-21' \
    -H 'anthropic-beta: experimental-claude-tag-2026-10-21' \
    -H "Authorization: Bearer $ANTHROPIC_API_KEY" \
    -d '{
          "match": {
            "hosts": [
              "example.com",
              "*.example.com"
            ]
          }
        }'
```